"Make review adversarial and verification mechanical" is one of the best practices in Anthropic's July 2026 guide to code migrations with Claude Code. According to Anthropic, adversarial review, in which reviewer agents challenge the work of other agents, allows for longer-running tasks and is often worth the token consumption. Verification is left to scripts, with a compiler, a diff or a test suite acting as the referee.